**Q: Why would a Claude client care what Jackson version my Maven config resolves to? And is there an override?**

The Anthropic Java SDK depends on Jackson for JSON handling, so it inspects the Jackson version at runtime and throws an exception when it detects an incompatible one. A typical trigger is a Maven or Gradle config that overrides the SDK's default of 2.19.4. The compatible range is 2.13.4 or higher.

An override exists for the case where the SDK threw but you are certain that your version is compatible: disable the check using `checkJacksonVersionCompatibility` on `AnthropicOkHttpClient` or `AnthropicOkHttpClientAsync`. Be aware of the cost. Once the check is disabled, there is no guarantee that the SDK works correctly.